**Lab exercise: call the Messages API from a Windows PC**

*Objective.* Install `ant`, Anthropic's CLI for the Claude API, on Windows and inspect a complete Messages API response.

*Background.* `ant` maps each API resource to a subcommand, so the command for this lab, `ant messages create`, corresponds to the Messages API. On Windows the CLI can be installed inside Windows Subsystem for Linux (WSL).

*Part 1: install.* Open a WSL terminal and run:

```bash
curl -fsSL https://platform.claude.com/install/ant.sh | sh
```

If the instructor names a version from the anthropics/anthropic-cli GitHub releases page, append it after `sh -s`, as in this example:

```bash
curl -fsSL https://platform.claude.com/install/ant.sh | sh -s 2.24.0
```

*Part 2: sign in.* Run `ant auth login` in the same WSL terminal.

*Part 3: send a message.*

```bash
ant messages create \
  --model claude-opus-5-6 \
  --max-tokens 1024 \
  --message '{role: user, content: "Hello, Claude"}'
```

*Part 4: record.* The output is the full API object. Copy down the values of `id`, `model`, `type`, `role`, `stop_reason` and `usage`, along with the text found in `content`.

*Discussion, with answers.*
1. What does `--message` contain? The role of the message (`user`) and its content.
2. You signed in inside WSL and then wrote a program that calls the API. Where should it run? Inside WSL as well, so that it finds the sign-in.
3. A month later you want to update `ant`. What do you run? The first install command from Part 1 again, since that is how a curl installation is updated.